**Styling and truncating text in a Claude Code mod: what are my options?**

`Text` draws a styled string on every surface, with the string in `children`:

```javascript
Text({ color: 'red', bold: true, wrap: 'truncate-end', children: ['Count: 0'] })
```

Its props include `color` (a theme key or a color such as `'red'`), `bold`, `dimColor`, `italic`, `wrap`, and `maxLines`. For `wrap`, use a value such as `'wrap'`, `'truncate'`, `'truncate-start'`, `'truncate-middle'`, `'truncate-end'`, or `'clip'`.

Two version limits apply. `maxLines` and `'clip'` need Claude Code v2.1.326 or later. The props `size`, `weight`, `mono`, and `tabular` need v2.1.299 or later, and on an earlier release a tree that uses one of them doesn't draw.